**Q: I'm writing a thin wrapper library around Claude Enterprise user management and want one class per resource. How many classes, and what paths do they map to?**

Plan for five. Every path sits under `https://api.anthropic.com/v1/organizations/` in the Admin API:

| Resource | Path | What it handles |
| --- | --- | --- |
| Members | `users` | List, look up, change role, remove, sign out everywhere (beta) |
| Invites | `invites` | Send, track and withdraw invitations |
| Groups | `rbac_groups` | Read, create, rename and delete groups |
| Group members | `rbac_groups/{rbac_group_id}/members` | Read, add and remove a group's members |
| Custom roles | `rbac_roles` | Read roles and their permissions |

Note that members live at `users`, and that group membership is nested beneath its group. Your custom-role class needs read methods only, because the API cannot modify roles. Requests for a Claude Enterprise (claude.ai) organization authenticate with an Enterprise Admin API key holding the matching scope.